# Decision guide: matching a question to the `creating-financial-models` skill

The `creating-financial-models` skill, a custom skill in Anthropic's claude-cookbooks repository, supports several kinds of model and several kinds of analysis. Two questions help in framing a request.

## What is being modeled?

- **A company that is mature with stable cash flows, growing along a J-curve, or in a turnaround:** corporate valuation.
- **An infrastructure, real estate or energy project:** project finance.
- **An acquisition:** mergers and acquisitions (M&A) analysis, which includes acquisition valuations, synergy modeling and accretion/dilution analysis.
- **A leveraged buyout (LBO):** LBO models, which include debt capacity assessment and returns analysis by internal rate of return (IRR) and multiple on invested capital (MOIC).

## What do you want to learn?

**If you need a valuation,** ask for discounted cash flow (DCF) analysis. It produces enterprise and equity values from models with multiple growth scenarios, works out the weighted average cost of capital (WACC), and handles terminal value by the perpetuity growth and exit multiple methods.

**If you need to know which assumptions drive the value,** ask for sensitivity analysis, and supply a base case model, the variable ranges and the metrics to track. You receive tables of value ranges, a tornado chart that ranks the key drivers, break-even analysis and charts of relationships. An example request is "Create sensitivity analysis showing impact of growth rate and WACC on valuation".

**If you need best, base and worst cases,** ask for scenario planning, and supply scenario definitions and assumptions, probability weights and key performance indicators. It returns a comparison table, probability-weighted expected values, a decision tree visualization and risk-return profiles.